**What could Anything's users build after the move to Claude that they couldn't before?**

Anything went from simple single-page tools to full-stack, multi-platform applications with backends, mobile apps, API and AI integrations, and product paywalls. Co-founder Marcus Lowe said in Anthropic's case study that moving to multi-page, full-stack apps that integrate many libraries takes a baseline level of quality, and added, "Claude helped us reach that level of quality." He also credited reliability: "Reliability at scale was also important, and that allowed us to focus more on building the agent and solving the full user job rather than just making the AI function."